**One version of my skill turned out broken. As far as I know the only delete is on the whole skill. Can I inspect and remove just that version?**

You can. The Claude Skills API addresses an individual version by adding `{version}` to the skill's versions path, and it supports both a read and a delete there:

```
GET    /v1/skills/{skill_id}/versions/{version}   GetVersion
DELETE /v1/skills/{skill_id}/versions/{version}   DeleteVersion
```

Call GetVersion to confirm you have the right one, then DeleteVersion to delete it. The delete you had in mind, `DELETE /v1/skills/{skill_id}` (DeleteSkill), is a different operation that targets the skill. If you don't know which version to address, `GET /v1/skills/{skill_id}/versions` lists them. No beta header is required on any of these calls.